**`ZoomVideoSDKSessionContext`**

`ZoomVideoSDKSessionContext` is the object handed to `joinSession` in the Zoom Video SDK for Windows. The quick start in the Zoom plugin's `video-sdk/windows` skill fills in `sessionName`, `userName` and a JWT `token`. One setting is marked important: `audioOption.connect` must be `false`, with audio connected only after the join. The example also leaves local video off and audio muted.

```cpp
ZoomVideoSDKSessionContext session_context;
session_context.sessionName = L"my-session";
session_context.userName = L"Windows User";
session_context.token = L"your-jwt-token";
session_context.videoOption.localVideoOn = false;
session_context.audioOption.connect = false;  // Connect audio after join
session_context.audioOption.mute = true;
```